**We aren't able to delete the External Storage for our drained EFS bucket. Fine to just pull Anthropic's IAM roles and move on?**

Don't pull them yet. With Enterprise Frontier Safeguards (EFS, in beta), a customer-owned bucket in the `draining` status has to be kept, along with Anthropic's access to it, until the delete of its External Storage (Anthropic's record of the bucket) has finished.

Not every organization can run that delete. On Claude Platform on AWS, for example, it isn't possible once a workspace has used the bucket. If you're in that position, talk to your Anthropic account team before you remove Anthropic's access.